**Same slow tool, same `status: "running"` reply. Some calls go through and others get a 400 about "a call made by a program." What differs?**

The caller differs. In the Claude Messages API, a call that Claude makes directly to a custom tool can be async. A call made by code that Claude wrote, known as programmatic tool calling, can't be, and a running result for it returns ``a `tool_result` for a call made by a program``.

To avoid the error with a slow tool, set this field on the tool, or leave the field out:

```json
"allowed_callers": ["direct"]
```

Claude then calls the tool directly. For a call that code has already made, send a final result in place of the running one.